**Which models support fallback credit on the Claude API, Google Cloud and Foundry?**

*We run on the Claude API now and may move some traffic to Google Cloud or Microsoft Foundry. Does the model list change?*

Fallback credit, the Messages API beta that discounts retrying a refused request on another model, has one list across the Claude API, Claude Models on Google Cloud (Anthropic managed and Google managed alike), and Microsoft Foundry (hosted on Anthropic):

- Claude Fable 5.2, Claude Fable 5.1 and Claude Fable 5
- Claude Mythos 5.2 and Claude Mythos 5.1
- Claude Opus 5.6, Claude Opus 5.5 and Claude Opus 5
- Claude Sonnet 5.6 and Claude Sonnet 5.5

Microsoft Foundry (hosted on Azure) has a shorter list: Claude Opus 5.5, Claude Opus 5, Claude Sonnet 5.6 and Claude Sonnet 5.5.